**Why key details belong at the top of a tool description**

Text that runs too long in a Model Context Protocol (MCP) tool description or in server instructions is cut by Claude Code, and only the part before the cut reaches Claude. Short wording with the important points first protects against that. Two default limits apply from v2.1.296: 16,384 characters for a tool description that Claude loads on demand through tool search, and 4,096 characters for server instructions and for descriptions of tools loaded upfront.